**Opening the Connectors Directory**

The Connectors Directory, Claude's catalog of MCP servers (connectors), has two entry points. For a person's own account, it is opened at claude.ai/customize/connectors. For Owners on Team and Enterprise plans, it is reached through **Organization settings > Connectors**, at claude.ai/admin-settings/connectors. Which address fits depends on whether the person is browsing for their own account or acting as an organization Owner.